For a production integration between Zoom RTMS and an AI service, the AI Integration Patterns guide in the Zoom plugin for Claude makes one model recommendation. The reason given is "supports vision + XML tagging", which contrasts with the free Gemma, Qwen and DeepSeek models that the same guide says can't analyze screen shares. The setup marked "Recommended for production" is OpenRouter with `google/gemini-2.5-pro`.